**Decision guide: how much to test a newly drafted Claude prompt**

Once a prompt for an application on the Claude API is drafted, the developer typically faces three options. They differ in what they cost during development and in how much risk they leave for production.

| Option | What the developer does | Consequence |
|---|---|---|
| 1. Test once | Runs the prompt a single time and decides it is good enough | Significant risk of breaking in production when users provide unexpected inputs |
| 2. Test a few times | Runs several trials and tweaks the prompt for a corner case or two | Better than option 1, but users often do very unexpected things that the developer has not considered |
| 3. Evaluate and iterate | Runs the prompt through an evaluation pipeline to score it, then revises it based on objective metrics | More work and cost, with much more confidence in the prompt's reliability |

An evaluation pipeline here means automated testing that scores a prompt, so that revisions can be judged by measurements.

**Reading the first two rows.** A single successful run covers one input, and unexpected inputs from users are what break such a prompt after deployment. A few runs with some patches improve on that, yet the application stays exposed to every case the developer did not think of.

**Reading the third row.** The extra effort is real. A pipeline needs upfront investment in time and in testing infrastructure. That investment pays back in the reliability and robustness of the finished application.

**Choosing.** When confidence in the prompt's reliability matters, option 3 is the one that supplies it. Its goal is to catch problems during development rather than after users run into them.